**Q: When a Claude model is marked "retired," does that apply on every cloud at once? We use both AWS and Google Cloud.**

Not necessarily. A retired Claude model may still be available on other cloud platforms, and the exceptions vary by model. Sorted by platform:

- **Claude Models on Google Cloud (Google managed):** Claude Opus 4.1, Claude Opus 4 and Claude Sonnet 4
- **Amazon Bedrock:** Claude Opus 4.1, plus Claude Sonnet 4.5 on `bedrock-runtime`

Claude Opus 4.1 is the only one of the four with an exception on both. Claude Opus 4 and Sonnet 4 are excepted only on the Google managed offering, and Sonnet 4.5 only on Bedrock. Where possible, move these workloads to the latest models using the migration guides.